Mei, a backend developer, types `skills-ref` in her terminal to check the instruction folder she wrote for Claude, and the shell can't find the command. She had assumed it was already on her machine.

`skills-ref` is the reference tool that checks a custom skill's frontmatter, the YAML block at the top of `SKILL.md`, against the Agent Skills specification. It isn't preinstalled. Mei clones the `agentskills/agentskills` repository from GitHub, where the tool lives at https://github.com/agentskills/agentskills/tree/main/skills-ref, and installs it into a Python virtual environment the way its README describes.

That install puts `skills-ref` on her `PATH` while the virtual environment is active, so she activates the environment in any terminal where she wants the command. From the folder that contains her skill directory, she can then run:

```bash
skills-ref validate ./my-skill
```